A Windows support specialist at an insurance firm finds a blocked `claude.exe` in a user's local app data and has to tell the security team whether it is legitimate.

With the standard Windows installer, Claude Desktop on third-party (3P) keeps its agent helper, the binary through which it runs chats, tasks, and Code sessions, at this path:

```
%LOCALAPPDATA%\Claude-3p\claude-code\<version>\<build-id>\claude.exe
```

The helper is Authenticode-signed, and the publisher is `Anthropic, PBC`. He can compare both the location and the signature against the blocked file.

This path applies to the standard installer only; with the Windows offline installer, the helper is inside the installed app package. Since `<build-id>` is a 12-character name that differs between builds, the allow rule should rely on the signing identity rather than on the path.